**Where Anthropic planned to show Claude for business intelligence and customer experiences**

Enhancing business intelligence and accelerating end-to-end customer experiences were the two uses of Claude that Anthropic said it would showcase in meetings with its AI experts. Anthropic wrote that it was "excited to showcase" both of them. Those meetings were to take place in Anthropic's own dedicated meeting spaces, and the event where Anthropic offered them was Google Cloud Next.